A manufacturer of pump components brought its own signing authority when it linked Claude to the parts database. The infrastructure engineer intends to swap that authority about a month before it lapses, which is how her team treats most deadlines.

One month is too late here. Her MCP tunnel in Claude Enterprise uses the **Your own CA** option, where CA means certificate authority. With this option the CA must be replaced more than 90 days before it expires. The date is on the tunnel's page under **Organization settings > Tunnels** in claude.ai, and she sets her own reminder from it, because the page's 30-day warning arrives too late for this option.

The server certificate is tracked separately. Its expiry date is in the install, where she checks that the daily renewal runs.